A librarian who codes on the side, Aiko is building a question-answering kiosk with Claude. She has been stuck for days polishing her very first set of instructions, hoping to get them perfect before testing anything.

The first step of a prompt evaluation workflow, the score-and-revise process taught in the Claude Academy course on Claude with Amazon Bedrock, asks for much less: write a basic prompt that you intend to improve. It is a template with a placeholder for the input. In Python, the course's example looks like this:

```python
prompt = f"""
Please answer the user's question:

{question}
"""
```

The `{question}` placeholder marks where each test question is merged in later. This draft serves as Aiko's baseline. She won't know whether it is effective until she evaluates it objectively, by running sample questions through Claude and having a grader score the responses.